To tell whether a Model Context Protocol (MCP) server is touched by Claude.ai's January 8, 2026 OAuth discovery change, check how its authorization server metadata was being found. A server is affected if it counted on discovery at `/.well-known/oauth-authorization-server/{path}` and did not implement Protected Resource Metadata (PRM). That is the group named under "Who is affected" in Anthropic's draft announcement in anthropics/claude-ai-mcp on the removal of the path-aware `auth_server_metadata` discovery fallback.